**Project Glasswing: continued expansion with U.S. Government partners**

Project Glasswing is the Anthropic initiative, launched in April 2026, that put Claude Mythos Preview and its successor Claude Mythos 5 in the hands of a small group of organizations securing the world's most critical software. On August 21, 2026, Anthropic said it was continuing to expand access to Claude Mythos through the project in collaboration with its partners in the U.S. Government. The expansion focused on protectors of critically important infrastructure that meet strict security control requirements.